Stacking a night's telescope frames takes an amateur astronomy app several minutes. The developer gave Claude a status-check tool, and the logs now show that check repeated over and over until the image is done.

The Claude API's wait tool gives Claude a way to wait for a result. It is part of async tools, where a slow custom call is answered at once and its output arrives later, on models that support them. Without it, Claude could only check on the work repeatedly or end its turn with nothing to say.

Add this entry to `tools` from the conversation's first request onward:

```json
{ "type": "wait_20261101", "name": "wait", "max_wait_seconds": 600 }
```

The API tells Claude the `max_wait_seconds` value but doesn't enforce it. The astronomy app's loop has to apply the 600-second limit itself and answer the `wait` call when time runs out.